# Guide: Matching an Accounting Task to a Rillet Tool in Claude

According to its Claude marketplace listing, the Rillet plugin accepts work in plain English: a user can query financials, analyze revenue and SaaS (software as a service) metrics, manage accounts receivable and accounts payable (AR/AP), and create journal entries. This guide groups the plugin's listed creation tools, plus two others, by the kind of record a request concerns.

**If the task concerns vendors and bills,** the relevant names are `create_a_vendor`, `create_a_bill`, `create_a_bill_payment` and `create_a_vendor_credit`. Applying a vendor credit has its own tool, `apply_vendor_credit`.

**If the task concerns customers and invoices,** look to `create_a_customer`, `create_an_invoice` and `create_an_invoice_payment`.

**For contracts,** `create_a_contract` creates one, and `amend_a_contract` is the tool for amending one.

**For products or credit memos,** the plugin lists `create_a_product` and `create_a_credit_memo`.

**For fields,** the two names are `create_field` and `create_field_value`.

As an illustration, a request to add a vendor, enter its bill and record a payment on that bill corresponds by name to three tools: `create_a_vendor`, `create_a_bill` and `create_a_bill_payment`.

Actions of this kind rest on the read and write access that the plugin gives Claude, which allows it to act directly in the user's books. The Rillet listing states that any entry Claude creates can be routed through Rillet for the user's approval before posting, and that this comes with a full audit trail.